A museum's oral-history transcription assistant holds very long sessions on the Claude API. Its developer saw that the API was shortening context and clearing old reasoning on its own, and started writing code to predict those changes so the app's stored history would match.

That code is unnecessary. Under preserved thinking, each replayed `thinking` block goes through a prefix check, which asks whether the conversation before the block is unchanged. The check runs on the request as the client sent it. Whatever the API adds or rewrites on its side is never counted as an edit: server-side compaction, context editing, thinking clearing, and the API's own injected text.

The developer's job is limited to the client side: keep what the app has already sent unchanged on later requests, and do not treat server-side rewrites as a cause when hunting for invalidated thinking.